**Q: Someone on my team says Slack's Claude-powered AI just ignores channel permissions when it searches and summarizes. True?**

Anthropic's customer case study on Slack says the opposite. Among the results it lists for the collaboration between Slack and Anthropic is that Slack's AI features, which are built on Claude models, respected content and channel permissions for enterprise security. That result sits alongside others such as search that locates relevant content quickly and personalized tone and format for user interactions. The case study also says Slack's AI solution has to meet the security and data protection needs of all customers, especially large enterprises.